**A `messages create` call from the `ant` CLI keeps misbehaving. Do I need a proxy to inspect the traffic?**

*My next idea was to put a logging proxy between the command line and the Claude API. Is there something simpler?*

You can skip the proxy. `ant`, the CLI for the Claude API, has a global flag called `--debug` that you can add to any command. It prints the exact HTTP request and the exact HTTP response, with headers and body for both, to stderr. API keys are redacted in that trace.

```bash
ant --debug messages create \
  --model claude-opus-5-6 \
  --max-tokens 1024 \
  --message '{role: user, content: [{type: text, text: "Hello"}]}'
```

The trace lets you compare the body that the CLI built from your flags with the body that you meant to send.